Kwame, a data engineer, finds two JSON files that he doesn't remember making: one in his home directory and one inside his pipeline project. He wonders where they came from.

Claude Code can create both of its personal settings files. It writes the user file, `~/.claude/settings.json`, when you save a user setting such as the theme. It writes the project local file, `.claude/settings.local.json`, when you give a standing approval on a permission prompt. A standing approval is an answer such as "Yes, and don't ask again" for a Bash command. Kwame changed his theme last week and gave that answer yesterday, which explains both files.

Letting Claude Code create them is optional, and he can also create either file himself. A hand-made `.claude/settings.local.json` needs to be added to `.gitignore` by the person who made it.